A ski-resort chatbot built on Claude has a Python test script that fills any gap with a placeholder and writes the row anyway. Its author likes that the results file always looks complete. Some rows for perfectly good answers, however, carry no token data.

This script is an eval runner, the code that runs the app on each test input and records a row of metrics. It should fail loud: when a case succeeded but a required field is missing, the runner raises an error and does not write the row.

```python
for field in ("usage", "cost_usd", "latency_s"):
    if row.get(field) is None:
        raise ValueError(f"missing {field} on successful case")
rows.append(row)
```

The check applies to successful cases. A placeholder there hides a runner bug, such as a field-name mismatch, behind a value that looks like a measurement, while an exception stops it from reaching the report.